An independent research analyst spent forty minutes rewording his request to Claude about a biotech company, while only the annual report sat attached. His time was going to the wrong place. What Claude returns is mostly determined by what it is given to read, so assembling the complete filing set matters more than polishing the wording.

For biotech due diligence with Claude, the required context is five documents, all as PDFs:

- the SEC filings: the 10-K, the 10-Q and the proxy
- the clinical trial protocol
- the patent filings

He should attach the whole set in one message before sending the prompt. With everything gathered, the request itself needs to state the decision, name those five documents and spell out the deliverables, such as a research memo and a downloadable model.